**Xcode as the launcher when strict sandbox mode is on**

Xcode lets you continue testing an iOS app with Claude Code Desktop on macOS without turning off strict sandbox mode. With that mode and Bash sandboxing on, Claude's simulator tools won't build the app, run it, or open URLs. Run the app on a simulator from Xcode yourself, then ask Claude to tap, type, and take screenshots on the same simulator. This workflow uses the iOS Simulator pane, which is in public beta.